**Choosing between a provisioned cluster and Serverless**

To reach a provisioned Redshift cluster, a request identifies it and adds either a database user or a secret; to reach Redshift Serverless, a request names the workgroup and authenticates through IAM, with a secret optional. The first case uses `ClusterIdentifier` with `DbUser` or `SecretArn`, and the second uses `WorkgroupName`, optionally with `SecretArn`. Only one target and one auth method are allowed per request, and `Database` must always be present. These are the connection fields of the Amazon Redshift Data API, described in the redshift plugin of Anthropic's claude-tag-plugins repository.